**Questions and answers: getting started with Claude Academy inside Claude**

*What is Claude Academy, and does it cost anything?*
It is Anthropic's learning site for Claude, at academy.claude.com, and it is free. Its courses, lessons, tutorials, and use cases cover Claude, Claude Cowork, Claude Code, the Claude Developer Platform, and more. The Claude Academy connector makes this material reachable from within Claude.

*Is a login required to use the connector?*
No. It needs neither an account nor a sign-in, and it doesn't know who is using it.

*Can the connector read the chat?*
It doesn't see the conversation. What it receives is the search words, filters, or page path that Claude sends. When an item is displayed as a card, meaning an interactive view read in place, the card requests the pages, images, and exercise code that it needs.

*How can someone see what has been published?*
Claude has a tool for this called `list_content`, which lists what is published on Claude Academy. Individual lessons appear in that list only on request, so a person who wants them should ask for them.

*Can exercises be done without leaving the card?*
Most of them can, in recent versions of the Claude desktop app or in recent versions of Chrome on a computer.

*Which items open elsewhere?*
Four kinds open outside the card: videos, quizzes, quick checks, and members-only lessons.